Plus AI MCP, the Claude marketplace plugin for making PowerPoint presentations with Plus AI, supports a user's own design assets. Custom PowerPoint templates and design references can be uploaded, and example slides can be used as well. Once templates are in place, the plugin can apply updates to presentations using them.